`_fbc` and `_fbp` are Facebook cookies used for targeted marketing on anthropic.com and claude.ai, lasting 2 years and 90 days respectively. On the same domains, Reddit's `_rdt_uuid` and `_rdt_cid` last 1 year each, and TikTok's `_ttclid` lasts 90 days. All five are third-party cookies in Anthropic's marketing category, which is not necessary to deliver Anthropic's Services.